**Skipping finished work across MCP tool calls**

Skipping finished work is the resume step for an MCP tool that spreads a long job over several calls. When Claude calls the tool again, it should pick up where it stopped instead of starting over. The need comes from the Claude app, which limits each call to a remote MCP server to four minutes on the web and desktop. An installer that updated three of 12 tablets would move on to the other nine.